Enable API Key (`POST /v1/organizations/api_keys/{api_key_id}/enable`, in the Claude API's beta organization API) is meant for keys in one state: disabled. It does not restore a key that has been archived, and it does not restore a key that has expired, because neither kind can be turned back on. One group of disabled keys is also excluded, as disabled Admin API keys are re-enabled only in the Console.